# Worked Example: A Firecrawl Layout Bug Fixed in One Slack Thread

This example follows a fix that the software startup Firecrawl made on September 15 with Claude Tag, as told in Anthropic's case study. Claude Tag is Anthropic's agent for team channels: a teammate tags Claude in a Slack thread, and Claude Tag reads all of that thread and posts its work into it for the team to see and steer. Firecrawl ran Claude Tag on Claude Opus 5 and then Claude Opus 5.5, and the case study does not say which version handled this thread.

**What was already in place.** Firecrawl had first rolled out Claude Tag in its support and engineering channels and in the channel for Firebrain, its internal collection of company knowledge, skills and tools. GitHub and read-only BigQuery analytics were connected afterward. Shared instructions and tool access are attached to each channel, which lets a new teammate tag Claude without any local setup.

**Step 1: the report.** Eric Ciarla, Firecrawl's cofounder and Chief Growth Officer, posted a screenshot in #ai-engineers and tagged @Claude. The image showed divider lines spilling into Firecrawl's navigation.

**Step 2: the diagnosis and pull request.** Claude followed the problem to four settings cards. Its pull request was up 9 minutes 30 seconds after the post, and 127 unit tests were passing.

**Step 3: the stated limit.** A login stood in front of the live page. Claude therefore reported that its layout check had been done on an isolated copy, and Ciarla knew from that report what remained unverified.

**Step 4: the review.** Ciarla reviewed the change and merged it, with under 18 minutes elapsed since the screenshot.

Ciarla explained the value of the format: "Claude posts its investigations and progress as an agent in the thread, which helps people see what it did and what still needs review."